**Watching, steering, or leaving a task alone**

You might start a task on the desktop, then open that session on your phone to see how far it has come, reply to a question Claude asked, or point the work somewhere else. You could also walk away and come back when it's done. Claude Cowork supports both styles: it displays step-by-step progress indicators, exposes Claude's reasoning and approach, and accepts corrections in the middle of a task. For complicated work, several sub-agents may be running at once under Claude's coordination.